# Contributor conventions for a module built on the Anthropic Terraform provider

A shared module stays predictable when its authors follow the same habits. These five suit a module that uses the Anthropic Terraform provider, which is in beta.

**Add member data sources knowingly.** Using `anthropic_organization_user` or `anthropic_organization_users` puts members' names, emails and roles into Terraform state, the plain-text record of what Terraform manages. Say so in the pull request that adds one.

**Describe organization state accurately.** It contains no secrets. It does list the workspace and service account layout, federation issuers and rules, encryption key identifiers, and the endpoint URLs and header names of OpenTelemetry destinations. A reader can tell from it which people and service accounts are able to act in the organization.

**Make secret inputs ephemeral.** An `anthropic_beta_vault_credential` takes its secrets through write-only arguments such as `token_wo` and `secret_value_wo`. Their values reach the API, while state and plans never hold them. Any variable that supplies one is declared like this:

```hcl
variable "mcp_token" {
  type      = string
  ephemeral = true
}
```

**Check for OAuth before adding a static token.** For a service that supports OAuth, choose an `mcp_oauth` credential with a refresh token in preference to a long-lived static token.

**Keep the full error text.** The provider reports an API error with its message, type, endpoint and request ID. When a problem needs reporting, the place is the provider's issue tracker at https://github.com/anthropics/terraform-provider-anthropic/issues, and the report should quote the request ID.